The sales lead at an invoice-processing startup hears that engineering holds a spreadsheet of companies from Anthropic and asks for a copy to mine for prospects. The engineer who downloaded it has to refuse.

That file is Anthropic's eligibility list for zero data retention (ZDR). A company building on Claude uses it to check which of its own customers, called end customers, can be offered ZDR. The list is confidential under the company's Agreement with Anthropic. Its only permitted use is checking eligibility, and it may be shared only with people inside the organization who need to see it for that work. Lead generation falls outside that use.

The engineer should also track which edition is on hand. Anthropic publishes the list as a series of versions. Every version is one complete CSV file and carries its own ID, which starts with `elst_`.